**Does the Zoom plugin for Claude have anything on getting an iPhone app into a Zoom meeting?**

Yes. The Zoom plugin, a Claude plugin for planning, building and debugging Zoom integrations, lives under `partner-built/zoom-plugin` in the `anthropics/knowledge-work-plugins` GitHub repository. Its Meeting SDK skill includes an example titled "iOS Join/Start Pattern", stored at `skills/meeting-sdk/ios/examples/join-start-pattern.md` inside the plugin.

The example describes two flows for an iOS app. One is joining a meeting as an attendee, and the other is starting a meeting as a host. It then gives three guardrails for both flows: keep the SDK secret out of the iOS app bundle, register delegates before initiating meeting transitions, and persist the minimal state needed for background recovery.